# Worked example: four emails through the Package Tracking Watcher

The Package Tracking Watcher is an example TypeScript listener in the Claude Agent SDK email agent demo. Its handler runs on incoming mail and proceeds only if the sender and the subject both qualify. After lowercasing, the sender must include `amazon.com`, `fedex.com`, `ups.com` or `usps.com`, and the subject must include "shipped", "delivered", "out for delivery" or "tracking".

The status comes from this helper:

```typescript
function extractStatus(subject: string): string {
  const lower = subject.toLowerCase();
  if (lower.includes("delivered")) return "delivered";
  if (lower.includes("out for delivery")) return "out for delivery";
  if (lower.includes("shipped")) return "shipped";
  if (lower.includes("label created")) return "label created";
  return "updated";
}
```

A second helper, `extractCarrier(from)`, returns UPS, FedEx, USPS, Amazon or `null` from the sender domain. The alert uses `priority: status === "delivered" ? "high" : "normal"`.

**Email 1: `alerts@ups.com`, "Your package was delivered".** Both conditions hold. The user sees `📦✅ Package delivered via UPS: Your package was delivered` at high priority.

**Email 2: `notices@fedex.com`, "Tracking update".** The word "tracking" passes the filter, but no status phrase matches, so the fallback applies. The alert is `📦 Package updated via FedEx: Tracking update` at normal priority.

**Email 3: `store@example.com`, "Your order shipped".** The subject qualifies and the sender does not, so the handler returns silently.

**Email 4: `notices@usps.com`, "Label created".** The sender qualifies, but the subject has none of the four keywords. The handler exits before `extractStatus` runs.

Suppose the body of Email 1 contains `1Z999AA10123456784` and no other long number. `extractTrackingNumber(body)` tries `/\b[0-9]{10,}\b/` (generic), `/\b1Z[A-Z0-9]{16}\b/` (UPS) and `/\b[0-9]{12,22}\b/` (FedEx) in sequence, returning the first hit or `null`. The UPS pattern matches here. The user does not see the number, because the handler leaves it out of the message.